`read:compliance_activities` or `read:org_audit` on a key that covers the organization gives access to personal data in Security posture attestation activities. When a person caused the activity, the Compliance API Activity Feed record holds their user ID, their email address at that time, and the IP address and user agent of the request. Such a key can go on reading these values after the person leaves the organization or their account is deleted.